A full-screen button inside an MCP App view (a rendered instance of the app's UI) serves conversations that lack Claude's side panel, so the view should keep its own. Where the side panel isn't available, requesting `fullscreen` from a click or key press in the view opens it full screen, if Claude offers that mode. This TypeScript uses the MCP Apps SDK, with `app` as the view's connected `App` instance and `<button id="expand">` in the view's HTML:

```ts
const expandButton = document.querySelector<HTMLButtonElement>("#expand")!;
expandButton.addEventListener("click", async () => {
  await app.requestDisplayMode({ mode: "fullscreen" });
});
```